**Fixing "No default connection is set"**

```
No default connection is set for Outreach, which is required before running
its actions.
```

A Zapier call failing with a message like this means the app's connection step was left incomplete, and the message itself names the fix. A single connected account does not become the default on its own; the build-connector skill in Anthropic's small-business plugin says Zapier intends this, making the owner's choice a conscious one. To resolve it, call `list_zapier_connections` to get the `connection_id`, then call `manage_zapier_connections` again with that value as `default_connection_id`.